A class reused from elsewhere in an application rarely has visibility that matches the JSON you want from Claude. For structured outputs, the Claude Java SDK starts by including `public` fields and `public` getters and excluding the non-`public` ones. To pull a hidden member into the schema without changing its modifier, annotate it with Jackson's `@JsonProperty`. To keep an exposed member out, mark it `@JsonIgnore`.

```java
static class Plant {
    public String species;        // included by default

    @JsonProperty
    String soilType;              // non-public, added

    @JsonIgnore
    public String displayColor;   // public, removed
}
```